**Code review: request body for Create External Key (Claude API, beta)**

The change under review registers a customer's Google Cloud KMS key through `POST /v1/organizations/external_keys`, a beta endpoint. The submitted body:

```json
{
  "provider_config": {
    "type": "gcp",
    "kms_arn": "<full resource name of the Cloud KMS key>"
  },
  "display_name": ""
}
```

**Comment 1, `provider_config`.** This object gives the KMS provider identity and auth coordinates, and it must follow one of three forms: `BetaAWSExternalKeyConfig`, `BetaGCPExternalKeyConfig` or, for Azure Key Vault, `BetaAzureExternalKeyConfigParam`. The draft mixes two of them, since `kms_arn` is an AWS field. With `type: "gcp"`, the Cloud KMS key's full resource name goes in `key_name`.

**Comment 2, `display_name`.** An empty string is too short, because the length must be between 1 and 255 characters. The parameter is optional, so either supply a readable name or drop it, in which case the returned `display_name` is null.

**Comment 3, missing `user_profile_id`.** The parameter is optional, like `display_name` and `geo`, but omitting it is allowed only for our organization's own key. This key is a customer's, so it needs the ID of the user profile that represents that customer. Without it, the key could not be attached to a Workspace that has a user profile, and we could not add the profile later.

Revised body:

```json
{
  "provider_config": {
    "type": "gcp",
    "key_name": "<full resource name of the Cloud KMS key>"
  },
  "display_name": "prod-us-key",
  "user_profile_id": "uprof_01SDCCSbTxrXDpWc1phhtcfK"
}
```